**Feedback loop and verifier subagent compared**

Stage 4 (Test) of Anthropic's AI-native SDLC playbook asks that each Claude session check its work before a human sees it, using tests, a build or a screenshot diff, and that the agent's configuration be regression-tested like code. Without an early signal, the playbook argues, a person must inspect everything the agent produced and becomes the bottleneck. It warns against confusing two mechanisms.

| | Feedback loop | Verifier subagent |
|---|---|---|
| Timing | Throughout the task, as many times as the work requires | Once the session believes the work is done |
| Role | The session iterates until the check passes | One way to package the final check |
| Context | The session checks its own work | A fresh window, so the verdict is not colored by the assumptions behind the code |

The loop is set up by the engineer running the session and has no prerequisites. It needs a test suite and a build that each run locally with one command. Multi-step checks get wrapped in one target, such as `make test` or `npm test`, that exits non-zero on failure, and each command is listed in CLAUDE.md's Commands section with an example of healthy output. UI work adds a browser tool or a screenshot utility wired in via MCP, plus the mock. Claude implements, screenshots, compares and adjusts; the playbook calls two or three rounds normal, each one improving the result.

The playbook's sample verifier, `.claude/agents/verifier.md`, only observes:

```
---
name: verifier
description: Runs the app and checks the change works before the session
  reports done
tools: Bash, Read
---
Start the app with make run. Exercise the changed behavior and the two
nearest neighboring flows. Report what you ran, what you saw, and any
behavior that does not match plan.md. Do not fix anything; report only.
```